Token counting, a Claude API feature for measuring a prompt in tokens, shows which Claude Haiku 5.5 prices apply to a document. Run it with the `claude-haiku-5-5` model. If the prompt comes to more than 100,000 tokens, the long-prompt prices apply ($0.50 USD per million input tokens, $2.50 USD per million output tokens). At or under that length, the rates are $0.10 USD and $0.50 USD respectively.